# How to Recover `claude.exe` After a Failed Claude Code Update on Windows

Use these steps when, immediately after Claude Code updated on Windows, you see `'claude' is not recognized` or `Couldn't start C:\Users\you\.local\bin\claude.exe`.

**1. Look for the executable.** Check whether `%USERPROFILE%\.local\bin\claude.exe` is still there.

- If it is present and the message was "not recognized", verify your PATH.
- If it is present and the message was "Couldn't start", apply the fix that the message gives.
- If it is absent, continue with step 2.

**2. Know what the backup looks like.** An update can fail to move the new version into place and then also fail to put the old one back. The folder is then left without `claude.exe` but with a backup whose name is `claude.exe.old.` plus a numeric timestamp. Before v2.1.281, Claude Code could delete this backup while `claude.exe` was still missing.

**3. Rename the newest backup.** Run this in PowerShell:

```powershell
Get-ChildItem "$env:USERPROFILE\.local\bin\claude.exe.old.*" | Sort-Object Name | Select-Object -Last 1 | Rename-Item -NewName claude.exe
```

The pipeline lists the backups, sorts them by name, keeps the last one and gives it the name `claude.exe`.

**4. Test it.** Run `claude --version`. A restored executable prints a version number.

**5. Reinstall if needed.** When no `claude.exe.old.*` file can be found, or `claude` keeps failing after the rename, install again:

```powershell
irm https://claude.ai/install.ps1 | iex
```